A platform engineer at a logistics company already runs an OpenTelemetry collector that gathers activity from most internal tools. The company has just rolled out Claude Desktop on third-party (3P), configured against Amazon Bedrock, and she wants its sessions to appear in the same dashboards. She assumes that she would have to leave Anthropic's crash reports and analytics switched on to get that data.

That assumption is wrong. Claude Desktop on 3P can export session activity to the organization's own OpenTelemetry collector, and this export works independently of the operational telemetry that the app sends to Anthropic. She can turn off the Anthropic-bound telemetry in managed configuration and still receive session activity in her collector. The export stays off until she sets it up, and the collector's address goes in `otlpEndpoint`.